**I maintain an MCP client. What are my obligations if the Agent Skills spec makes a breaking change someday?**

The Model Context Protocol (MCP) Skills Extension, SEP-2640 (created 2026-04-23), gives clients two obligations of different strength. If the Agent Skills specification changes in a backwards incompatible way, your client MUST honor any backwards compatibility mechanisms that the Agent Skills specification provides. It also SHOULD continue supporting the specification as it stood before the incompatible change. This matters because the extension delegates the skill format to the Agent Skills specification, whose future revisions apply automatically. SEP-2640 itself is preserved as accepted, so confirm these rules in the current MCP specification and its changelog.